# Worked Example: Reading Repeat Requests for a Connector in the Claude API

Suppose two members of an organization, Dana and Ravi, want the same directory connector, and events unfold in this order:

1. Dana asks for the connector.
2. Ravi asks for it.
3. A decision is made.
4. Dana asks again.

To see who asked, a developer calls List Connector Request Requesters, part of the Claude API's beta organization API, putting the connector's ID in place of `{directory_connector_id}`:

```
GET /v1/organizations/connector_requests/{directory_connector_id}/requesters
```

**How many entries are there?** Three. The endpoint lists the members who asked for one directory connector, and it gives every request its own entry. Because Dana asked again after the decision, she appears once for each of her two requests. Ravi appears once.

**What order are they in?** The endpoint puts the newest request first, which produces this sequence:

1. Dana's second request
2. Ravi's request
3. Dana's first request

**What does each entry represent?** In the Claude API, a single member's request for the connector is a `BetaConnectorRequestRequester` object, which is listed under the Connector Request it belongs to. Dana's two requests are two such objects.

**Can an entry be referred to by its own ID?** It cannot, since the `BetaConnectorRequestRequester` object has no ID.

In this case three entries correspond to two people. A count of the entries for this connector gives the number of requests, which is three, and overstates the number of members who asked, which is two.